`bedrock-mantle` and `bedrock-runtime` are the two Amazon Bedrock endpoints, and each spells the Claude Haiku 5.5 ID its own way. On `bedrock-mantle`, `anthropic.claude-haiku-5-5` replaces `anthropic.claude-haiku-4-5`. On `bedrock-runtime`, `global.anthropic.claude-haiku-5-5` replaces `global.anthropic.claude-haiku-4-5-20251001-v1:0`. Both Claude Haiku 4.5 and Claude Haiku 5.5 accept a regional prefix instead of `global.` on `bedrock-runtime`. AWS's model card for Claude Haiku 5.5 lists the regions each endpoint serves.